A brand-new Security posture integration has no recorded start for a completed daily re-read, the once-a-day 15-day read of the Compliance API Activity Feed. It may begin as far back as it needs, because activities are kept for 6 years. An integration whose latest recorded start is more than a day old counts back 15 days from that start for its next daily re-read. In both cases the chosen time goes in the `created_at.gte` parameter.